**Design note: placing the trust boundary for a local CLI**

A trust boundary is the point where data from a less trusted party reaches code that acts on it. The Claude Cookbook recipe "The vulnerability detection agent" (April 22, 2026), written in Python on the Claude Agent SDK with `claude-opus-4-7`, shows how the placement of that boundary drives ratings. Its sample refined `THREAT_MODEL.md` covers `canary`, a demo C utility run as `./canary <input_file>`.

**Where it is recorded.** The "Entry points & trust boundaries" table gives each input four fields: entry_point, description, trust_boundary and reachable_assets.

**The decision.** The caller and the `canary` process share one uid, so the agent drew no boundary between them. It placed the boundary between the untrusted file content and the parser.

**A threat that stays minor.** T6 concerns `argv[1]`, which is opened with no canonicalization or allow-list, so symlinks and device nodes such as `/dev/zero` are accepted. The initial draft gave its likelihood as unknown, pending the invoker's privilege. The refined model rates it low for impact and low for likelihood, because the caller is already the user and path tricks cross no privilege boundary.

**A threat that is critical.** The author of the file is the attacker, and `canary` runs with no sandbox. T10, post-exploitation blast radius, is therefore critical. Code execution inherits the user's full ambient authority:

- SSH keys
- browser cookies and session tokens
- cloud CLI credentials in `~/.aws` and `~/.config/gcloud`
- persistence through `~/.bashrc`, user-level cron, user systemd units or login items